A procurement analyst comparing vendors of automated customer service has been asked by his manager for a measured result, and a general claim of quality will not do. For Decagon, the customer support platform that builds its AI agents on Claude, there is a published number he can cite. Anthropic's Decagon case study reports that Decagon reduced over-inferencing rates by 70% with Claude.

The figure appears as a headline of the case study, "70% reduction in over-inferencing rates," and again as the first item in its list of results. When the analyst adds it to his comparison, he should attribute it to Anthropic's case study and keep it tied to Decagon, since it describes that company's result with Claude.